**Working on several tasks at once in Claude Desktop**

To pursue multiple tasks at the same time in Claude Desktop's Code tab, give each task its own conversation. The keyboard route is **Ctrl+N** on Windows or **Cmd+N** on macOS, and the sidebar offers **+ New** or **New session**. Moving among the conversations takes **Ctrl+Tab** or **Ctrl+Shift+Tab**. Each one keeps its own context and runs independently of the rest, and Claude Code calls it a session.